An office administrator at a home care agency worries that a new tool will keep its own copy of the schedule, leaving her to reconcile two versions every morning.

Zingage, the Claude-powered AI agent platform described in Anthropic's case study, avoids a second copy by operating inside the agency's electronic medical record (EMR). There it reads caregiver profiles, writes shift notes, updates schedules and posts visit documentation, directly in the systems that agencies already use. The study explains why this matters: because every action happens natively in the EMR, it is immediately visible to the agency's existing workflows and audit systems. There is no synchronization layer, meaning no separate step that copies data between systems, to introduce errors or delays. The administrator would see a changed shift in the record she already checks.